Standing mode is the scheduled sweep of the crm-autopilot skill, part of Anthropic's small-business plugin in the GitHub repository anthropics/knowledge-work-plugins. Without it, crm-autopilot is a tool that the business owner has to remember to use. With standing mode set up, the skill runs on a schedule and keeps the CRM, the owner's record of contacts and deals, current on its own.